`aiven-getting-started` is one of two skills in the Aiven plugin for Claude. According to its description, it is meant to get an agent from zero to a working Aiven service, with or without an Aiven account, and without stopping to wait for a human. The skill is for use when the user asks for a database or data service, PostgreSQL being one example.